**Resuming a conversation after a worker restart**

A support bot's worker dies mid-conversation, and a new worker has to continue it on the Claude API. Reconstructing the turns from the app's ticket and reply tables is risky on models with preserved thinking (Claude Mythos 5.2 and Sonnet 5.5+ among them), where earlier `thinking` blocks are checked against the messages that preceded them. A changed earlier turn costs the later reasoning (`drop_block`) or fails the request (`error`). The new worker should load a verbatim copy of the outgoing `messages` array and of the assistant content that came back. This practice is called storing and echoing wire bytes.